**Unformatted payloads, unverified patterns and capped stream logs in the MCP Inspector**

Content larger than 256 KiB appears without pretty-printing in the content viewer of the MCP Inspector (v2). A schema pattern labeled unverified has exceeded the per-pattern or per-schema limits of the linear-time matcher that checks it. For a streamed response, the Network log stores the body only up to a cap, so an endless stream cannot use up the memory of the web backend. All three are deliberate bounds on server-sized work, applied because an unvetted MCP server decides how much data it sends.